**How to tell a Helm cluster has finished switching certificates**

Two signs mark the end of the switch on a Helm-installed Claude Enterprise MCP tunnel whose supplied server certificate now comes from a new certificate authority (CA): a completed rollout, and no old pod in the output of `kubectl -n mcp-tunnel get pods -l app.kubernetes.io/component=gateway`. The rollout is one you trigger yourself, separately in every cluster, with `kubectl -n mcp-tunnel rollout restart deployment/mcp-tunnel`.